**Question:** Our script now has to read members too. How do I edit our existing Claude Enterprise admin key to include `read:members`?

**Answer:** You can't. The scopes of an Enterprise Admin API key are selected at creation, and no scope can be added afterward. Replace the key instead:

1. Have a primary owner create a new key on the API settings page in claude.ai (**API** under **Organization settings**), selecting the scopes that the script already uses plus `read:members`.
2. Switch the script to the new key and check that its calls succeed.
3. Delete the old key on the same page.

Before creating the replacement, write down every scope that the program needs, so that you select the whole set at once.